`tracks resources on workspace X, but the credentials in use target Y` is a message that `ant apply` prints when `claude-lock.json` was written with different credentials, such as another `ant` profile or another org. The runbook for the self-hosted sandbox demos in anthropics/claude-quickstarts gives two fixes. Re-run the command under the original profile with `--profile`, or delete the lockfile so that fresh resources are created in the current workspace.